A procurement manager sitting in on a design review counts fewer options in the ranking than the engineers said they tried, and asks where the others went. The answer lies in the variant manifest contract of the claude-for-manufacturing plugin (GitHub repository anthropics/claude-plugins-official). A variant manifest has one row per design variant, each with a `status`, and the `trade-study-report` skill builds its comparison from it.

When a row's `status` is `regeneration_failed` or `skipped`, the skill does three things. It lists the variant as an unevaluated option, excludes it from the ranking, and says that it was excluded. Scoring such a variant at zero would place it first on a lower-is-better criterion such as mass. The manager can look up the reason for each one in the row's `status_detail`.